Choir directors send scanned scores to a part-transposing app built on the Claude API. The app embeds some scans directly in the request and uploads others once for reuse. Last month the company started using its own encryption key, and the developer wants to know which scans it protects.

The route a scan takes makes no difference. With customer-managed encryption keys (CMEK) on Claude Platform, the customer's key encrypts message content plus files and attachments, whether they arrive inline or through the Files API. Backups and snapshots need no separate handling, since they inherit the key.

Timing does make a difference. Data written before the key took effect remains encrypted with Anthropic's key, so scores uploaded before that point last month are outside the company's key, while later ones are under it.